A query dataset mapped with scArches (single-cell architecture surgery) needs its genes matched to the pre-trained reference model. The overlap is measured by intersecting the two sets of gene names, after which the query is cut down to the reference's genes. Genes that the query lacks get zeros automatically through `prepare_query_anndata`, according to `scarches_mapping.md`, the file in the scvi-tools skill of Anthropic's bio-research plugin that labels this gene matching as critical.

```python
reference_genes = reference_model.adata.var_names
query_genes = adata_query.var_names
common_genes = reference_genes.intersection(query_genes)
print(f"Overlap: {len(common_genes)}")
adata_query = adata_query[:, reference_genes].copy()
```